**Q: I assumed the claude-code-setup plugin only suggests Ruff for Python formatting these days. We're on Black and isort, so is there nothing for us?**

There is. The plugin's claude-automation-recommender skill covers both setups with PostToolUse hooks, which are commands that Claude Code runs automatically on the PostToolUse event.

For Black/isort, it looks for a `pyproject.toml` with black/isort, a `.black` file or `setup.cfg`, and recommends a PostToolUse hook that formats Python files for consistent formatting. Ruff has a separate pattern: on finding `ruff.toml` or a `pyproject.toml` with `[tool.ruff]`, the skill recommends a PostToolUse hook that both lints and formats, with the stated value of fast, comprehensive Python linting.